`testDeauthorization()` appears in the Marketplace Publishing & ISV Guide of the Zoom plugin, which is in Anthropic's knowledge-work-plugins GitHub repository. It tests, before a Zoom Marketplace submission, what happens when a customer uninstalls the app. The function simulates an `app_deauthorized` webhook carrying a test `account_id`, looks up that account's installation, and asserts that the result is null.

```javascript
async function testDeauthorization() {
  // Simulate deauth webhook
  await simulateWebhook('app_deauthorized', {
    account_id: testAccountId
  });
  
  // Verify cleanup
  const installation = await getInstallation(testAccountId);
  console.assert(installation === null, 'Installation should be deleted');
}
```